A proxy that quietly resends a request can cost you a customer's connection in Claude Platform Linked billing (beta). Refresh tokens work once, and one that arrives again over 30 seconds after its first use ends the connection and forces a new link. The lone repeat tolerated inside those 30 seconds is meant for recovering a lost answer. Both the proxy and the HTTP client therefore need automatic retries switched off for the refresh request.